**I have an ID that starts with `estrg_` and the `anthropic` Python package. How do I get Anthropic to verify the EFS bucket behind it?**

That ID names an External Storage, which is Anthropic's record of your bucket in the Admin API for Enterprise Frontier Safeguards (EFS, in beta). Pass it to `activate` as the only argument:

```python
import anthropic

client = anthropic.Anthropic()

storage = client.beta.organization.external_storage.activate(
    "estrg_01SDCCSbTxrXDpWc1phhtcfK"
)

print(storage.status.type)
```

The request carries no body. Anthropic checks your Amazon S3 bucket, its KMS key, and the roles for Sealed Safety Data while the request is running. When all the checks pass, the printed status is `available`, and the bucket is ready to attach to a workspace.